Section 9.4.2 of FDA-Clinical-Protocol-Template.md, an asset of the clinical-trial-protocol skill in anthropics/healthcare, asks for the statistical procedure used on each primary endpoint, with examples including multiple regression, repeated measures mixed models, logistic regression and Analysis of Covariance (ANCOVA). The protocol should describe the model's covariates and factors, give a rationale for the covariates, and explain how they will be selected to achieve a parsimonious model. If specifying covariates is deferred to the Statistical Analysis Plan (SAP), the protocol notes that instead.